In a support ticket routing system that uses Claude, edge case handling is the criterion concerned with the hard tickets: those that are unusual or complex. Evaluating it means assembling a dedicated test set of such edge cases and measuring routing accuracy on that set. Aim for 80 percent accuracy or better on these challenging inputs.